Moving a Claude application to `bedrock-mantle` or `bedrock-runtime` changes who can continue a stopped turn. The AWS account, not an organization and workspace, becomes the boundary for using the token. Work submitted through batch inference jobs neither receives a token nor is able to send one. Message threads are missing on Amazon Bedrock altogether, regardless of whether turns are resumed. The token in question is the resumption token of Resumable Messages, offered in beta on Bedrock outside AWS GovCloud.